**Our team uses Claude through Google Cloud, the Anthropic managed setup. What URL and credentials do I use to list external keys there?**

On Google Cloud (Anthropic managed), send the beta List External Keys request to `claude.googleapis.com` and authenticate with an access token from gcloud:

```bash
curl https://claude.googleapis.com/v1/projects/$ANTHROPIC_GOOGLE_CLOUD_PROJECT/locations/global/claudeOrganization/invoke/v1/organizations/external_keys \
    -H 'anthropic-version: 2026-10-21' \
    -H "Authorization: Bearer $(gcloud auth application-default print-access-token)"
```

The URL has two parts. A Google Cloud prefix names your project through `$ANTHROPIC_GOOGLE_CLOUD_PROJECT`, uses the `global` location and ends in `claudeOrganization/invoke`. The usual Claude API path, `/v1/organizations/external_keys`, follows it. The bearer value is the output of `gcloud auth application-default print-access-token`, in the spot where a direct Claude API call puts `$ANTHROPIC_API_KEY`. The result is a list of your organization's external key configs, newest first.